Most lookups in a grant-finding tool for nonprofits are quick, so its developer picked a Claude model by the cost of a typical request. The invoice came in far above that estimate, driven by a few sprawling searches.

Models should be compared on the hardest tenth of the workload, not on the median task. On a typical task every model looks similar and the cheapest looks best. The bill is decided by the tasks that the cheap model fails, because a failed attempt still bills its tokens and the retry bills again.

The expensive tail matters even when nothing fails. On one 20-problem research run by Anthropic, two problems carried 43% of the spend. The developer should collect the hardest tenth of the grant searches, run each candidate Claude model on them, and compare cost per completed task there.